A developer on a finance systems team is reading through a session in which a colleague pulled wallet data into Tres Finance. She wants to know how the colleague's plain answer about what to fetch became an API value.

Step 2 of the `tres-data-collection-commit` skill, part of the TRES Finance plugin for Claude Code, asks the user "What do you want to collect?" The skill tells Claude to use the `AskUserQuestion` tool if it is available and plain text otherwise. The answer maps to the GraphQL parameter `balancesOnly`:

| User choice | `balancesOnly` |
|---|---|
| Full data collection | `false` |
| Balances only | `true` |

Full data collection gathers all transactions and current balances. Balances only gathers current balances with no transactions. The chosen value is later passed to the `triggerCommit` mutation, which starts the collection.